**Q: So in the Application part, the clinic memo skill tells me which facts matter but I do the applying, and the Conclusion is empty. Have I got that straight?**

Yes. In the `memo` skill of the legal-clinic plugin (Anthropic's anthropics/claude-for-legal repository), the Application is a `[STUDENT ANALYSIS: ...]` block listing key facts and state-specific questions. Its eviction example mentions a heater broken since November and asks whether written notice or rent deposited in escrow is a procedural prerequisite. You apply the rule yourself. The Conclusion is explicitly blank and holds only a prompt:

```
[STUDENT CONCLUSION: Based on your research and analysis above, what's the
likely outcome? How strong is this defense? What are the weaknesses?]
```